A parking-garage operator's rate-setting agents have a working signer for assertions, and the next hop is an OAuth server that turns them into proxy tokens. Its admin lists the terms: JWT bearer grant, two scopes, and multipart bodies only.

All of that maps to the `inference.credentials.exchange` settings of a self-hosted Claude Managed Agents server, which apply with `inference.credentials.supplier: oauth_exchange`. An exchange requires two of them. `token_url` is the OAuth token endpoint where the assertion is traded for a token, and `grant_type` is the grant that the server sends. The optional `scope` lists scopes separated by spaces. Requests are encoded as `form` unless `encoding` is `multipart`.

```yaml
inference:
  credentials:
    exchange:
      token_url: "https://auth.example.com/oauth/token"
      grant_type: "urn:ietf:params:oauth:grant-type:jwt-bearer"
      scope: "models.invoke usage.report"
      encoding: multipart
```

For a token server that accepts ordinary form requests, the `encoding` line can be dropped.